**I made an environment at claude.ai/code with wider network access, but it won't show up when I try to pick it for Claude Tag. What did I do wrong?**

You created it in the wrong place. Environments made at claude.ai/code belong to your individual account, and they never appear in Claude Tag's picker.

To give Claude Tag more than its starting Trusted access level, which covers a documented set of package registries and developer hosts, open the Cloud environments page in Organization settings. Create an organization-shared environment there with a more permissive network level. Full access allows any domain. Then pin that environment on the scope that needs it, such as a workspace or a channel.